**Q: In Claude Code's Accept Edits mode, does a file command still get auto-approved if something is stuck in front of it, like `timeout`?**

It does when the prefix is a safe one. Claude Code 2.1.97 and 2.1.98 improved Accept Edits mode to auto-approve filesystem commands that are prefixed with safe environment variables or process wrappers. The changelog gives two examples:

```bash
LANG=C rm foo
timeout 5 mkdir out
```

The first line has an environment variable as its prefix, and the second has a process wrapper. Version 2.1.97 also changed two other modes: auto mode and bypass-permissions mode now auto-approve sandbox network access prompts.